While moving a tutoring app's C# backend onto Vertex AI, Amara swapped in `AnthropicVertexClient` from the Anthropic C# SDK's Anthropic.Vertex package. Most of the app kept working, but one code path that manages per-student records now crashes with a `NotSupportedException`, and she suspects a mistake in her configuration.

That code path makes `UserProfiles` requests, and `AnthropicVertexClient` does not support them. Version 0.7.0 of Anthropic.Vertex, released on 2026-10-20, made such requests throw `NotSupportedException` on this client. The exception is deliberate, and it reports a limit of the Vertex client. Amara should find the places where her backend sends `UserProfiles` requests through `AnthropicVertexClient` and remove or redesign them for the Vertex AI deployment.